**My manager wants to know whether Claude Code is paying for itself. Is there something ready-made, or do I build the measurement stack from scratch?**

Start with the Claude Code ROI Measurement Guide, a GitHub repository at https://github.com/anthropics/claude-code-monitoring-guide. It is a guide to measuring return on investment for Claude Code, and it goes through telemetry setup, cost analysis, productivity metrics and automated reporting. For the infrastructure side, the repository includes Docker Compose configurations that are ready to use, along with Prometheus and OpenTelemetry setups. For the reporting side, it has templates for generating productivity reports that integrate with tools like Linear.